A freelance bookkeeper pays for Claude Pro and has written a small Python script that has Claude sort her clients' receipts. She wants to know whether her subscription includes any allowance for scripted work like this, or whether she has to set up separate billing.

Her script uses the Claude Agent SDK, so the monthly Agent SDK credit fits her case. Starting June 15, 2026, eligible users on Pro, Max, Team, and Enterprise plans can claim this credit through their Claude account. It is separate from the plan's usage limits, applies only to Agent SDK usage, and refreshes with the billing cycle. The credit is tied to Claude subscription plans: Claude Platform accounts that use an API key don't receive it and stay on pay-as-you-go billing.